To begin expansion planning for Germany with Anthropic's employment-legal plugin, from the claude-for-legal repository, a user types the command followed by the country:

```
/employment-legal:expansion-kickoff Germany
```

A user who has not named a country can type the command by itself, and will then be asked which country is meant:

```
/employment-legal:expansion-kickoff
```

Both forms invoke the same skill, `expansion-kickoff`, which opens an international expansion project for a new country.